**When does the basic Sign in with Claude redirect need changes?**

*I've got the standard redirect to `https://auth.claude.com/oauth/authorize` working. Are there situations where the plain version isn't what I want?*

Three situations alter that first step of Sign in with Claude, which is in beta:

- **Keeping the URL's values out of the browser.** Send a pushed authorization request. This adds one request from your back end.
- **Needing a new ID token later.** Ask for a refresh token.
- **Adding Claude as a login for someone already logged in to your product.** Begin the flow from a form, not from a link.

The last case is the one to check if your product lets existing, logged-in users connect Claude as another way to sign in.